**A security gap with no single defective component**

Multiple systems and assumptions on a public-facing Comcast platform each looked correct when reviewed on their own, yet their interaction produced a critical authentication vulnerability. Because the gap emerged across interacting components, Anthropic says it was difficult to detect through conventional approaches. Finding it took reasoning that held code, configuration and application behavior in view together, and the model that did so, as reported in October 2026, was Claude Mythos Preview.